Section 3 of the Claude for Legal Individual Contributor License Agreement v2.2 contains a termination rule for patent licenses. It applies if any entity institutes patent litigation, including a cross-claim or counterclaim in a lawsuit, against the Contributor or any other entity, alleging that the Contribution or the Work contributed to (a product owned or managed by Anthropic, PBC) constitutes direct or contributory patent infringement. Any patent licenses granted to the litigating entity under the agreement for that Contribution or Work then terminate as of the date the litigation is filed.